**Persisting the fallback position alongside a stored conversation**

To resume a Claude conversation in a different process on the fallback entry it had reached, store the state's index with the conversation and set it on a fresh state object. The original object won't be there, since it exists only in memory. In Go:

```go
saved := state.Index()

restored := &betafallback.BetaFallbackState{}
restored.SetIndex(saved)
```

Other languages spell the accessor `Index` (C#), `index()` (Java), or `index` (Python, TypeScript, PHP, Ruby). The object is `BetaFallbackState`, part of the beta client-side refusal fallback middleware.